Orders at a 3D-printing service pass through an agent that slices models on the shop's own machines. One job shows a tool call with nothing after it, and the developer hunts for an approval request that does not seem to exist.

This shop uses Claude Managed Agents (beta) with a self-hosted sandbox, meaning a sandbox on its own infrastructure. In that arrangement, an `agent.tool_use` event can be waiting for your sandbox to return the tool's result. The missing piece may be output from the shop's machine, not a person's decision.

So when a session in a self-hosted setup appears stuck on an `agent.tool_use` event, check whether your sandbox has returned the result for that call. If the session went idle with `stop_reason.type` set to `requires_action`, `stop_reason.event_ids` lists the events it is waiting on.